On an online-course platform, a backend developer has started a run of his code-review agent and now wants to tell it to look at the login code. He is unsure where the instruction goes. In Claude Managed Agents, an instruction to a session is sent as an event. The Python SDK method is `client.beta.sessions.events.send`, which takes the `session_id` and an `events` list. An event of type `user.message` holds a `content` list, and the instruction sits in a block of type `text`. To see the events that follow, he should open the session's event stream before making this call.

```python
client.beta.sessions.events.send(
    session_id=session.id,
    events=[
        {
            "type": "user.message",
            "content": [{"type": "text", "text": "Review the auth module"}],
        }
    ],
)
```